Dmitri tests software for a small training company, and he needs to know which web address Zoom itself opens when someone launches the company's app. He also wants to check that the project's settings hold the same address. The variable for this is `ZOOM_APP_URL`, which the partner-built Zoom plugin's Zoom Apps SDK reference, in Anthropic's knowledge-work-plugins repository, describes as the "URL loaded by Zoom client". Its required status is listed as "Usually", so most setups need it, though it isn't marked "Yes" the way the client ID, client secret and redirect URI are. To find the value, Dmitri follows Zoom Marketplace -> your Zoom App -> Basic Information and reads the Development URL / Home URL. He then compares that address with the `ZOOM_APP_URL` line in the project's `.env` file. It is a separate key from `ZOOM_APP_REDIRECT_URI`, which holds the OAuth callback URL.